The no-gap change procedure for a Claude Enterprise MCP tunnel on Docker Compose moves a single host from its current Compose project to a second one. It has five steps, in this order:

1. Make the change.
2. Start the new proxy.
3. Start the new tunnel client.
4. Test the new project.
5. Stop the first project.

Run every step in one shell, from the install's deployment directory. The step that starts the proxy records the shell variables `OLD` and `NEW` for the two project names, and the later commands read them.